**`Server process has exited` and `Failed to write to server process`**

`Server process has exited` and `Failed to write to server process` are two errors from the Ruby client in the Model Context Protocol (MCP) tutorial "Build an MCP client" that share one remedy. Check the server path that was passed to `client.rb`. Then run the server command directly, outside the client, to see whether the MCP server starts.